The operator at a recipe subscription service sends a short message to the Keycloak administrator: "Can I just enter our tools domain once and let it cover everything underneath?" The operator runs a self-hosted Claude Managed Agents deployment, and the administrator has built a realm that accepts its workload authorization grants for a meal planner MCP server.

The administrator says no. For that realm, the operator lists only the meal planner server's full URL, and no other server sits under that URL's path. A shopping list server placed at a subpath of the meal planner's URL would break the rule.

Keycloak doesn't check `resource` in the grants, so a realm serves one deployment's agents and one MCP server with one tenant. In a shared realm, one MCP server can get a token that another accepts. The shopping list server needs its own realm.